# Design note: which Claude Console pages IAM actions govern on Claude Platform on AWS

An access design for Claude Platform on AWS has to account for two request paths in the Claude Console. Some pages read and write through the AWS gateway, where IAM actions apply. Others send requests straight to Anthropic, and those requests skip IAM action checks.

**Through the gateway, governed by IAM actions:** Files, Skills, Batches, Sessions, Environments, Credential vaults, Memory stores, Webhooks, and Encryption keys. Workspaces belongs here too, apart from spend limits. So does Agents, apart from the **Observability** tab, which displays an agent's session analytics.

**Direct to Anthropic, bypassing IAM action checks:** Usage, Cost, Logs, HIPAA compliance, and Spend limits. Three more pages are direct with one gateway element each:

| Direct page | Part that uses the gateway |
| --- | --- |
| Rate limits | The **Request higher limits** button |
| Agents overview | The list of agents |
| Compliance | The **Compliance API** toggle |

## The Console role is a separate control

Some direct pages are restricted by Claude Console role, which is either Admin or Developer. **Logs** is one: it needs Admin. It lists per-request metadata such as time, model, workspace, token counts, and status, and its entries contain neither prompts nor responses.

IAM can limit the role that a principal selects at sign-in. Allow `aws-external-anthropic:AssumeConsole` solely in a statement conditioned on `aws-external-anthropic:Capability`, with the value `admin` or `developer`. If some other statement also allows the action, as `aws-external-anthropic:*` does, the principal can choose either role.